Beta headers, which Claude API requests send to enable beta features, were dropped for several tool features in February 2026. Fine-grained tool streaming went first, on February 5, for every model and platform. On February 17, the code execution tool, web fetch tool, memory tool, and tool use examples no longer required one, and the web search tool was listed that day as available with no beta header.